**`limit` and `page` on List Plugin Installation Settings**

The `limit` and `page` query parameters control pagination on List Plugin Installation Settings (`GET /v1/organizations/plugins/{plugin_id}/installation_settings`, Claude API Plugins API, Claude Enterprise only). `limit` sets the number of items per page, defaults to 20, and ranges from 1 to 100. `page` has a maximum length of 2048 and takes the `next_page` token of the previous response. Each response contains `data`, an array of installation settings, and `next_page`, which is a string or null.